Automatic activation when working with Rust files depends on one earlier step, which is installation. That can be done via rustup, via Homebrew, or via a package manager. These are the usage instructions in the Claude plugin marketplace listing for Rust Analyzer LSP, the plugin that brings the official Rust language server into Claude Code.